**Three Ways to Reframe a Research Question**

Anthropic's Bio-Research plugin, published in the GitHub repository anthropics/knowledge-work-plugins, contains a skill called scientific-problem-selection. Its Intuition Pumps reference lists systematic prompts, called "intuition pumps," for generating research ideas. Pumps #5, #6 and #7 each change a different habit: the coordinate a scientist plots against, the number of questions a project serves, and whether attention goes to what is present or what is missing.

*Changing the coordinate.* Intuition Pump #5, "Pick a New Axis," starts from the observation that dynamic processes are almost always plotted with time on the x-axis. It asks, "What non-temporal coordinate could reveal new biology in your system?" The example given replaces time with "infection progression" markers, which enables monitoring of asynchronous cells.

*Changing the scale of the goal.* Intuition Pump #6, "Create a Technology Platform," asks whether a scientist could build something that enables many questions instead of answering a single one. Three examples illustrate it: antibodies for intracellular targets and not just extracellular ones, AI that predicts which perturbations are needed to reach desired cell states, and universal genome delivery vehicles.

*Changing what counts as evidence.* Intuition Pump #7, "Dogs That Don't Bark," asks why something does not exist or occur, on the premise that absence can be as informative as presence. Among its sample questions are why some catalytically inactive enzymes persist through evolution and why certain cell types don't exist in certain tissues. The prompt put to the user is, "What absence puzzles you in your field?"

All three belong to Phase 2 of the workflow, where the skill tells Claude to guide the user through the pumps that are relevant to that user's answers to the opening discovery questions.